# Choosing a Setup Route for Managed Agents When `ant` Is in Doubt

Integration code for Claude Managed Agents has a setup half and a runtime half. Setup creates the agent and its environment (the sandbox) once; runtime is SDK code executed on each invocation. The default setup route is definition files synced by `ant apply`, which records IDs in `claude-lock.json`. These questions settle whether that route is open.

**Is the CLI new enough?** Run `ant --version`; 2.18.0 is the minimum. If `ant` is absent or older, installing or upgrading comes first. A coding assistant asks before running an installer and does not switch to the SDK silently.

**Which platform?** `ant auth login` has a substitute on two platforms:

| Platform | Instead of `ant auth login` |
|---|---|
| Claude Platform on AWS | Set `AWS_REGION` and `ANTHROPIC_AWS_WORKSPACE_ID` |
| Claude Models on Google Cloud (Anthropic managed) | Use the latest `ant` with that platform's own setup |

**CLI declined or uninstallable?** Write an SDK script headed `# ONE-TIME SETUP - run once, save the IDs` that calls `environments.create()` and then `agents.create()`. Keep it apart from `sessions.create()`: an unguarded pairing makes a fresh agent for every run, the leading Managed Agents anti-pattern. If everything must live in one Python file, creation goes under `if not os.getenv("AGENT_ID"):`.

**Does the agent run on a schedule?** After both IDs exist, call `deployments.create()` with `schedule`, `initial_events` and `async_tools`. Deployments arrived later than the rest of Managed Agents, so an installed tool may lack them. Check in Python or the shell:

```python
hasattr(client.beta, "deployments")
```

```sh
ant beta:deployments --help
```

When support is missing, send raw HTTP to `POST /v1/deployments` with the `managed-agents-2026-04-01` beta header, and leave a note on which parts become SDK calls after an upgrade.